A product manager for a pest-control advice bot asks her developer a pointed question: when the first model says no right away and another model steps in, is the company paying for the no?

The bot uses server-side fallback, the beta Claude API feature (header `server-side-fallback-2026-07-01`) that retries refused requests on another model. The answer depends on what happened to the attempt. One that declined before producing any output is billed only when its refusal falls in one of the billed categories. The developer can find an attempt's category in `trigger.category` on the `fallback` block that follows it.

Two other cases cost nothing. An attempt that couldn't start is not billed. Neither is an attempt skipped by sticky routing, the behavior that bypasses the first model on later turns when the request keeps its `fallbacks` field.